**Which .NET packages let a C# app trace Claude requests**

A C# team that hasn't adopted the OpenTelemetry SDK and wants to watch spans for its Claude requests on the console adds `OpenTelemetry.Exporter.Console`, which installs that SDK with a console exporter. A team already on the OpenTelemetry SDK can leave it out. Both teams need the library that emits the spans, the Anthropic C# SDK, whose package name is `Anthropic`.

```bash
dotnet add package Anthropic
dotnet add package OpenTelemetry.Exporter.Console
```